An intermittent crash in a firmware build has occupied Saoirse for two days. Claude Code keeps offering quick guesses, and she has taken to typing "think harder about this" at the end of every message.

Claude Code has a direct control for this, the effort level, which is the reasoning level the model works at. Running `/effort` shows the current level, and she can raise it for hard debugging or design work such as this crash:

```text
/effort
```

She should read the current value first and not assume there is room to raise it. Default effort levels vary by model, so her session may or may not be below the maximum. If the level turns out to be at the top already, other checks for weak answers remain: `/model` for the active model and `/context` for how full the context window is.